`request_uri_parameter_supported` is `false` in the discovery document for signing in with Claude (beta). The value means that `auth.claude.com` will not fetch an authorization request from a URL hosted by the developer. It does not rule out a pushed authorization request (PAR). The PAR endpoint returns a `request_uri`, and the app places that value in the authorization URL. The `request_uri` parameter is sent only after a PAR.